A penetration tester noted a finding's number in his ticket, but the finding is no longer anywhere in the scan results. He wonders whether it was erased outright.

The Compliance API can settle it. `GET /v1/compliance/activities` records a `claude_code_security_vulnerability_deleted` activity when a Claude Code Security vulnerability finding was permanently deleted:

```
GET /v1/compliance/activities?activity_types[]=claude_code_security_vulnerability_deleted
```

The activity carries two identifiers of different kinds. `scan_id` is a string, the tagged ID of the scan that the finding belonged to. `vulnerability_id` is a number, the finding's numeric ID as shown in the product, so it can be compared with the number in his ticket. The `actor` field shows who deleted it.

Dismissing a finding or marking it fixed is a different event, recorded as `claude_code_security_vulnerability_updated`.